`startCollaborate(options)` is the single method that appears under Collaborate APIs in the Zoom Apps SDK (`@zoom/appssdk`) API reference. That reference belongs to the `zoom-apps-sdk` skill of the Zoom plugin, a partner-built Claude plugin in the GitHub repository anthropics/knowledge-work-plugins. The documented call is awaited and passes an options object with `shareScreen` set to `true`:

```javascript
await zoomSdk.startCollaborate({ shareScreen: true });
```